A PHP brainstorming board for an advertising team is meant to show Claude's slogan ideas as they form, yet all events arrive in one lump. The developer suspects the HTTP client that got picked up automatically, and she prefers naming the streaming client in code to relying on discovery.

The Anthropic PHP SDK offers the `streamingTransporter` request option for this case. It takes a streaming-capable client that implements PSR-18, the PHP standard for HTTP clients. It is the alternative to installing Guzzle and letting the SDK discover it. Here the supplied client is a Guzzle instance with streaming turned on:

```php
use Anthropic\RequestOptions;
use GuzzleHttp\Client as GuzzleClient;

$client = new Client(
    requestOptions: RequestOptions::with(
        streamingTransporter: new GuzzleClient(['stream' => true]),
    ),
);
```

The alias `GuzzleClient` keeps Guzzle's class apart from the SDK's own `Client`. A client that buffers responses would not fix the lump, because streaming needs the body delivered incrementally.